**`roles/cloudkms.cryptoKeyEncrypterDecrypter` and `roles/cloudkms.viewer` in EFS**

These two roles give the EFS key service access to a platform's own Cloud KMS key when it offers Enterprise Frontier Safeguards (EFS, beta) on Google Cloud. Both are bound to the key service's account. The commands below cover the `us` region. Run them for every region the key serves, with `ar-us`, `ar-eu`, or `ar-global` in the address.

```bash
gcloud kms keys add-iam-policy-binding KEY \
  --project=KEY_PROJECT_ID --keyring=KEY_RING --location=LOCATION \
  --member=serviceAccount:cmek-service@pinnacle-antfort-ar-us.iam.gserviceaccount.com \
  --role=roles/cloudkms.cryptoKeyEncrypterDecrypter

gcloud kms keys add-iam-policy-binding KEY \
  --project=KEY_PROJECT_ID --keyring=KEY_RING --location=LOCATION \
  --member=serviceAccount:cmek-service@pinnacle-antfort-ar-us.iam.gserviceaccount.com \
  --role=roles/cloudkms.viewer
```